**Cutover gates before production traffic reaches Claude Models on Google Cloud (Google managed)**

A team moving off Claude Models on Google Cloud (Anthropic managed) can treat the migration as a series of gates, each passed before the next.

**Gate 1: access.** Confirm that the project can use Agent Platform and that the calling identity meets the requirements. That includes an IAM role with the `aiplatform.endpoints.predict` permission, such as Agent Platform User (`roles/aiplatform.user`), and Google Cloud credentials.

**Gate 2: model IDs.** Search the configuration for models earlier than Claude 4.6. In those IDs, the hyphen ahead of the snapshot date turns into `@`, so `claude-haiku-4-5-20251001` is written `claude-haiku-4-5@20251001`.

**Gate 3: features.** Look for anything that the Google-managed offering lacks. Among API endpoints, those are the Message Batches API, Models API, Admin API, Compliance API, and Usage and Cost API. Agent Skills, the MCP connector, programmatic tool calling, and Claude Managed Agents are unsupported too. The Files API, URL sources for images and documents, code execution, web fetch, advisor, and the `fallbacks` parameter complete the list.

**Gate 4: tests.** Send one simple test request to prove the setup, and only then run the application's own code.

**Gate 5: capacity and cost.** Read up on rate limits before shifting production load. Google Cloud manages rate limits and quotas, and its "Quotas for Anthropic Claude models" page covers requesting an increase. Invoices come from Google Cloud, with prices on its "Generative AI pricing" page. The endpoint type (global, multi-region, or regional) affects the price, and on Claude 4.5 and later models the multi-region and regional endpoints cost 10 percent more than global.